**Q: So if an investigator turns out to have a potential conflict of interest, my reading of Anthropic's clinical trial protocol skill is that removing them is just one option among several. Have I got that right?**

You have. In the conflict management process of the clinical-trial-protocol skill, from Anthropic's life-sciences repository, the sponsor first reviews investigators' financial disclosures. If it identifies a potential conflict of interest (COI), it assesses whether the conflict could affect data integrity.

Four mitigation strategies are listed: increased monitoring, independent data verification, excluding the investigator from the study, and disclosing the COI to the institutional review board (IRB) and in publications. The IRB may also review and approve, or it may require additional mitigation.